Turning recorded meetings into clean English notes, across 18+ Indian languages, is the job of a product called Vylo. Its entry in the Claude marketplace sums up the purpose in three words, "Your meeting memory". By that entry's description, Vylo does two things for the user: it makes a recording of the meeting, and it writes up the notes in English.